Someone researching Lithuanian or EU law in Claude may begin with a case number and want the decision, or may have only a topic to search on. Others need particular passages out of a long document, or guidance from a state authority or a municipality. All four of these tasks appear in the marketplace listing of the Vasara plugin as things a user can do with it.